**From a mixed set of batch results to a follow-up batch**

After a batch finishes on Claude Platform, its results may hold both answered requests and refused ones. To get another attempt at the refused group, scan the results, collect the requests that were refused, and submit that collection to a different model in a new batch. The work therefore spans two batches: the original, and a follow-up made of its refusals. Claude Platform shows this procedure, with a sample and its result, under the name "Retrying refused batch requests."